Austin Lau's Claude Code workflow for Google responsive search ads helps brainstorm and create upload-ready ad copy. It draws on existing campaign and ad performance data to inform what types of messaging resonate with prospects. Anthropic's January 2026 article reported that the workflow saved hours per week on copy creation and character validation, which let Austin, a growth marketer at Anthropic, run more copy experiments and iterate faster on what performs best.